A personal benchmark, as taught in the Claude Academy course AI Fluency for Scientists (beta), is a repeatable way to measure whether AI is getting better at the tasks you care about. The course recommends building one because new models come out often and their public scores say little about your own work. With it, you can tell in minutes whether a new model is better at your tasks.